**When to set `otlpProtocol` to `grpc`**

`otlpProtocol` selects the transport for OpenTelemetry export in Claude Desktop on 3P (third-party deployments). It should be set to `grpc` only if the collector also accepts OTLP/HTTP at the address in `otlpEndpoint`, because some exports still travel over HTTP to that endpoint. Otherwise the administrator keeps the default, `http/protobuf`, and points `otlpEndpoint` at the collector's OTLP/HTTP receiver, usually port 4318.